**Activating a plugin installed partway through a Claude Code session**

Halfway through a long refactoring session, a backend engineer installed a plugin and tried to use it straight away. Nothing responded. The `/plugin` panel lists the plugin as installed and shows no errors, and she would prefer to keep her session open.

When a plugin is installed, error-free, and was added during the current Claude Code session, the fix is one command at the Claude Code prompt:

```text
/reload-plugins
```

The output starts with `Reloaded:` and gives counts of plugins, skills, agents, hooks, and servers. If something failed to load, Claude Code adds `N errors during load. Run /plugin for details.`, where `N` is the number of errors. In that case she runs `/plugin` and reads the **Errors** tab, where each message comes with a guidance line.